A product writer at a small software company is asked to explain, in words an ordinary customer understands, what each permission requested by the company's Zoom app allows. The Zoom plugin's Marketplace Publishing & ISV Guide says that each OAuth scope, meaning each named permission the app requests, should have a clear user-facing description in the Zoom Marketplace. It offers three models to follow:

| Scope | User-Facing Description |
|---|---|
| `meeting:read` | View your meetings |
| `meeting:write` | Create and update meetings on your behalf |
| `recording:read` | Access your meeting recordings |

Each example addresses the customer directly and states what the app can see or do. The work is also a review item: the guide's pre-submission checklist for Marketplace review asks that all required scopes have descriptions.